**Q: Hi, first week on this codebase. Our logs list tokens for a model that refused before a fallback model answered. Should I tell my manager we were charged for it?**

Hold off until you check two things. In a server-side fallback response on the Claude API (the beta feature that retries a refused request on another model), a declined attempt always reports its tokens in `usage.iterations`, billed or not. The numbers show what the attempt processed and are no proof of a charge.

First, see whether the attempt declined partway through its output, which is billed. Second, if it declined before any output, read `trigger.category` on the `fallback` block that follows it. That kind of attempt is billed only in the billed categories.